**Reference card: where an inline agent's settings come from**

With dynamic workflows in Claude Managed Agents (beta), the session agent (the agent a session runs) writes a workflow, a program that runs other agents in session threads. An agent that the workflow itself defines is an inline agent. Its configuration comes partly from the workflow and partly from the session.

| Setting | Origin |
| --- | --- |
| System prompt | Written by the workflow. It is not the session agent's prompt. |
| Name | Given by the workflow, or assigned by the server if the workflow gave none. |
| Description | Given by the workflow. |
| Model | The session agent's model. |
| Tools, MCP servers, skills | A subset of the session agent's. The inline agent gets all of them, but the API doesn't guarantee it. |
| Tool permission policies | Each tool keeps its policy. |
| MCP credentials | The ones the session resolves for those servers. |

**Recognizing one.** Read the thread's `agent` field (`Agent` in C# and Go). An inline agent shows `type` `inline` and has neither an `id` nor a `version`. An agent that you listed in `predefined_agents`, inside the `workflows` setting of the `multiagent` block, shows its `id` and `version`. The thread of a subagent you listed shows those two values as well. The list is named `predefinedAgents` in Java and PHP and `PredefinedAgents` in C# and Go.

**Consequences.** A rule that appears only in the session agent's system prompt isn't carried over as the inline agent's prompt, while a permission policy on a tool stays in force. Client code that stores `agent.id` for every thread has to allow for its absence. Code that counts on every inline agent having a particular tool relies on behavior the API doesn't promise.